**Q: We just loaded our claims for Anthropic's healthcare fraud-detection skill, and my manager wants to know what gets verified before we trust the load. What does the validation cover?**

The per-payer `validate.sql` script in the skill's claims loading covers four kinds of checks:

- Row counts, compared against the payer's original data.
- Null rate for each required column: `claim_id`, `billing_npi`, `hcpcs`, `dos_from` and `allowed_amount`.
- Format checks, applied to `billing_npi` and `hcpcs`.
- A referential check that every `claim_lines.claim_id` exists in `claims`.

The skill's LOAD-CLAIMS.md guide, in the anthropics/healthcare repository, has Claude run the script after the converter and then report the counts and any validation failures.